**What to request from the authorization server's owner**

Three pieces of information define the request that an agent's developer makes of an authorization server: which IDs to allow, which MCP server they are allowed for, and which scope. The list of IDs holds the agent and every subagent that calls that MCP server, so naming only the top-level agent is incomplete when a subagent makes calls too. With those IDs allowed for, say, `tickets:read` on a ticketing MCP server, the authorization side of a workload authorization grant (beta, self-hosted Claude Managed Agents) covers that agent.